An instructional coach once printed a note-taking table whose empty rows had shrunk to slivers, leaving nowhere to record what students said. Before recommending Claude's lesson materials to her teachers, she asks how tables meant for handwriting are laid out.

Anthropic's k12-lesson-plan-creation skill (repository anthropics/k12-teacher-skills) tells Claude, in its guide claude-artifact.md, to set a height on every row someone writes in, because a row left to size itself around empty cells collapses to almost nothing. A student's cell gets about an inch and a half, up to two inches for the youngest students. Rows on the observation grid get 1+ inches; that grid belongs to the observation template, which the teacher writes on during class. The observation grid also starts a page of its own, and its rows share that page.